**I've just inherited a Salesforce org and want a broad health check. Am I right that the audit skill in the Cirra AI Salesforce Admin plugin can turn out as many as 15 documents?**

Yes, for a full scan. The skill is called sf-audit, and its Claude marketplace description says that a full scan can produce 15 documents. The audit runs across a Salesforce org's Apex, Flows, LWC, data model and permissions, plus the other domains named in the skill's argument hint. When the whole org is more than you need, sf-audit in Cirra AI Salesforce Admin also offers a scoped scan, which gives a narrower report than the full run.